**Failing plugin validation on type findings**

Type problems in the TypeScript hooks module of a Claude Code plugin show up only as warnings during an ordinary validation run. A plugin author who wants them to cause a failure passes `--strict`. This type check was introduced on November 12, 2026, in Claude Code 2.1.323, as part of `claude plugin validate`.

```
claude plugin validate            # type findings are warnings
claude plugin validate --strict   # type findings fail validation
```